**Q: After Claude Cowork finishes reviewing a data room, how do I get the results into our matter files and into formats the deal team uses?**

Two connectors cover the output side. Through the iManage connector, Claude writes the document index, the issues list, and the diligence summary back to the matter workspace. With the Microsoft 365 connector, the document index lands as an Excel file and the diligence summary as a Word document, ready for the deal team.

So iManage addresses where the work product is stored, and Microsoft 365 addresses the format in which it arrives. Each tool needs its own connector in Claude Cowork, so add both if you want both results.